**Q: Aren't AI agents really only valuable for software engineers?**

Not according to the survey that Anthropic and the research firm Material ran for the 2026 State of AI Agents Report. Coding led adoption, but the impact reached beyond engineering. Data analysis and report generation (60%) and internal process automation (48%) both ranked among the highest-impact use cases for agents. Looking forward from the time of the survey, 56% of organizations planned to implement agents for research and reporting over the next year. Anthropic published these findings, drawn from over 500 technical leaders, on December 9, 2025.